**How long after an Access Transparency event arrives can I prove it's in the log? Are checkpoints issued on a fixed timer?**

Checkpoints follow growth: Anthropic publishes a new one whenever your transparency log (beta) gets larger. A checkpoint is the signed statement of the log's size and root hash, and an inclusion proof shows that one event sits at its position under a checkpoint.

The proof for a newly served event therefore becomes available once a checkpoint covering that event's position has been published. Normally that happens very shortly after the event appears. Ask for the proof before then and you get a `404`. Have your client wait a short delay and send the request again.